**Q: I'm adapting the email-agent demo's Finance Email Tracker. Its classification schema makes `amount` and `date` mandatory, doesn't it?**

No, only `isFinancial` and `confidence` are required. The tracker, an example TypeScript listener in the UI State and Components Specification of the email-agent demo (anthropics/claude-agent-sdk-demos), passes this JSON schema to `context.callAgent`, the method that calls an AI agent for structured output:

```typescript
schema: {
  type: "object",
  properties: {
    isFinancial: { type: "boolean" },
    confidence: { type: "number" },
    amount: { type: "number" },
    category: { type: "string" },
    type: { type: "string", enum: ["expense", "income", "other"] },
    date: { type: "string" },
    description: { type: "string" }
  },
  required: ["isFinancial", "confidence"]
}
```

The other five properties (`amount`, `category`, `type`, `date` and `description`) are optional in the schema, even though the `FinancialClassification` interface that the result is cast to declares all seven fields as non-optional.